**System prompt specialization**

System prompt specialization gives separate agents their own tailored system prompts when tasks need personas, constraints or instructions that conflict. Anthropic's article "Building multi-agent systems: When and how to use them," dated January 23, 2026, says this produces more consistent results when a single agent would otherwise have to switch between conflicting behavioral modes. It offers two contrasts: a customer support agent must be empathetic and patient while a code review agent must be precise and critical, and a compliance-checking agent needs rigid rule-following while a brainstorming agent needs creative flexibility.